A solar installer's sizing assistant assembles its request settings from several config files, reloaded on every turn. After someone edits one file mid-afternoon, conversations in progress start failing, while fresh ones work.

The assistant uses message threads, a beta Claude API feature that keeps a conversation on the server so later turns send only new messages. Some fields are fixed: each request must repeat the values from the create request. They are:

- `model`, `tool_choice` and `thinking`
- `context_management` and `output_config`
- `mcp_servers`, except each server's authorization token
- the `skills` in `container`
- the top-level `cache_control`
- the set of betas in the `anthropic-beta` header, which includes `message-threads-2026-08-12`

Any difference, including one beta added or dropped, returns a 400 error coded `thread_fingerprint_mismatch`. Save these values when the thread is created and reuse them for that conversation. New values require a new create request with the full history.